**I never set `strict` on my Claude Code marketplace entries. If an entry lists commands and the plugin's `plugin.json` does too, does the entry overwrite them?**

No, the entry's commands are added. Leaving `strict` unset on a `marketplace.json` plugin entry means `strict: true`, the default. Under that setting the plugin's `.claude-plugin/plugin.json` is the authority, and Claude Code appends the entry's component fields to it. Appending covers `commands`, `agents`, `skills`, `outputStyles`, and `themes`.

The sixth component field, `hooks`, is the exception. The entry's hook matchers replace the manifest's matchers per event. So when the entry and `plugin.json` both define matchers for the same hook event, the entry's matchers take the place of the ones in `plugin.json` for that event.